**Q: How are the three statements supposed to tie together in the model-builder plugin's 3-statement-model skill?**

The skill's formula reference, `formulas.md` in Anthropic's anthropics/financial-services repository, lists core linkages among the income statement (IS), balance sheet (BS) and cash flow statement (CF):

```
Balance Sheet:        Assets = Liabilities + Equity
Net Income:           IS Net Income → CF Operations (starting point)
Cash Flow:            ΔCash = CFO + CFI + CFF
Cash Tie-Out:         Ending Cash (CF) = Cash (BS Asset)
Cash Monthly/Annual:  Closing Cash (Monthly) = Closing Cash (Annual)
```

Net income from the income statement is the first line of cash from operations (CFO). The change in cash is CFO plus cash from investing (CFI) plus cash from financing (CFF). Ending cash on the cash flow statement must equal the cash asset on the balance sheet, and monthly closing cash must match annual closing cash.